# Briefing for platform engineers: Claude usage reports on AWS and Google Cloud

Organizations that reach Claude through a cloud provider can call both endpoints of the beta Usage and Cost Analytics API: `/usage` for token and request counts, and `/cost` for USD cost. An Admin API key plays no part on either platform.

**Claude Platform on AWS.** Send requests to the Claude Platform on AWS base URL with that platform's authentication. AWS IAM authorizes them through two actions, `ListAccountUsage` and `ListAccountCost`. Scope is regional: a call sees only the workspaces in the AWS region of the endpoint it reaches. An organization with workspaces in three regions makes three calls and combines the results.

Some dimensions hold no value on AWS. These are `null` on every row:

- `user_profile_id`, `claude_tag_category` and `claude_tag_user_id`
- the Claude Managed Agents dimensions `agent_id`, `environment_id`, `deployment_id` and `session_id`

A per-agent or per-session breakdown can't be built from these rows on Claude Platform on AWS.

**Claude Models on Google Cloud (Anthropic managed).** Use the organization-level base URL with Google Cloud credentials. Permissions are separate per endpoint: `usageAnalytics.list` for `/usage`, `costAnalytics.list` for `/cost`. A job that reads both needs both.

**Timing.** Expect data within 4 hours of the underlying usage in the typical case, and up to 24 hours at the slow end. For comparison, the legacy Usage and Cost API showed usage in about 30 minutes and cost once a day. Check `data_refreshed_at` in each response: anything later than that timestamp is missing or partial, and the period before it isn't guaranteed complete.